Fifty is the most people from outside your organization who can be invited to a single Claude artifact, and someone who hasn't accepted yet counts toward that number just like someone who has. An invitee has 30 days to accept before the offer lapses; after acceptance, it never expires. The messages themselves arrive in English. These limits apply to inviting people by email from an artifact's Share menu, which is in beta on Pro, Max, Ultra, Team, and Enterprise plans.